**What is an "initializer session" for Claude's memory tool?**

It is the opening step of the multisession software development pattern, used when Claude works on one project across several agent sessions. The initializer is the first session, and it prepares the memory files before any substantive work on the project begins. Three things go in:

- **A progress log**, which tracks what has been done and what comes next.
- **A feature checklist**, which defines the scope of the work.
- **A reference to any startup or initialization script** the project needs.

These files are stored under `/memories` through the memory tool, whose file operations your application executes. Later sessions read them to recover the state of the project.